Nadia, a paralegal, tries to sign in to AWS for Claude Desktop on third-party (3P), and her browser shows a blocked-site page. Her firm uses Claude Platform on AWS as the inference provider, and the administrator has already allowed `oidc.<sso-region>.amazonaws.com` and `portal.sso.<sso-region>.amazonaws.com`.

Those two hosts cover only part of the flow. For IAM Identity Center sign-in with Claude Platform on AWS, the browser also needs to reach:

- The organization's AWS access portal, such as `*.awsapps.com`
- The external identity provider, if IAM Identity Center uses one

The administrator checks which address Nadia's browser was trying to load, then allows the access portal on the perimeter firewall, the corporate network boundary that controls what the device can reach. Because the firm's IAM Identity Center hands sign-in over to an external identity provider, the administrator allows that provider's hosts as well.